`computer_toolset_20260801`, the toolset version that took Anthropic's computer use tool out of beta, was supported with five models on the Claude API at its general availability announcement. Anthropic's claude.com changelog listed them as Claude Fable 5, Claude Mythos 5, Claude Opus 5, Claude Sonnet 5 and Claude Opus 4.8.